If automated systems analyze data held in your own cloud account for misuse patterns across many requests, the Zero Data Retention (ZDR) setup is Enterprise Frontier Safeguards (EFS), which is in beta. If that automated safety monitoring is absent and real-time safeguards are used, the setup is Legacy ZDR. In the Legacy ZDR case, Anthropic keeps neither prompt nor response once it has returned the API response, apart from what complying with law or combating misuse requires.